**Spotting read-only repository changes on a Claude Tag Bundle**

Repositories that become read-only on a Bundle, or stop being so, are reported by GitHub ID, in fields separate from the ones for write access. Open the Activity Feed's `ccr_agent_proxy_profile_updated` event and find the `github_access_changes` item for the GitHub organization in question. Newly read-only repositories are in `read_only_repo_ids_added`, and those no longer read-only are in `read_only_repo_ids_removed`. A long list may have been shortened, which the item flags by setting `read_only_repo_ids_truncated` to `true`. The Compliance API must be on for recording, and the Claude Tag API is beta and Claude Enterprise only.